**When the user wants Claude to do something else altogether (Claude Agent SDK)**

Suppose Claude asks for approval to run a tool, and the user decides that the whole task should change course. A deny message from the `canUseTool` approval callback can steer Claude toward an alternative, which Claude reads before deciding how to proceed, but that is only a nudge. For a full change of direction, the application skips past the pending tool request and hands Claude fresh instructions directly. The Claude Agent SDK mechanism for doing so is streaming input.